`JsonOutputFormat`, `anthropic.JSONOutputFormatParam` and `jsonSchemaOutputFormat()` all fill the format slot of a request's output config. Claude's structured outputs feature reads a raw JSON schema from that slot and makes the response follow it. The C# and Java SDKs nest `JsonOutputFormat` in `OutputConfig`. The Go SDK nests `anthropic.JSONOutputFormatParam` in `anthropic.OutputConfigParam`. The TypeScript SDK assigns the return value of `jsonSchemaOutputFormat()` to `output_config.format`.

```csharp
OutputConfig = new OutputConfig { Format = new JsonOutputFormat { Schema = schema } }
```

```go
OutputConfig: anthropic.OutputConfigParam{Format: anthropic.JSONOutputFormatParam{Schema: schema}}
```

```typescript
output_config: { format: jsonSchemaOutputFormat(schema) }
```